A user who deletes a chat in claude.ai usually takes that chat's artifacts away with it. The same holds for other deletions of the chat, although exceptions exist in which content remains. An integration that stored a `claude_artifact_version_...` ID earlier may therefore find that it no longer matches any version readable through Anthropic's Compliance API. In that situation either artifact endpoint responds with HTTP 404, type `not_found_error`, and a message that quotes the ID after the words `Artifact version not found`.